**Our checkpoint job worked with a child org's key. We swapped in the parent's key and it now fails with 400. What changed?**

The first thing to check is `organization_id`. Each request to the Access Transparency transparency log (beta, Compliance API) reads one organization's log. An organization-level key defaults to its own, so the parameter is optional there, though if sent it must name that same organization. A parent-organization Compliance Access Key can read every enrolled child's log, but it has to name one child per request, and leaving the parameter off returns `400`.

```bash
curl --fail-with-body -sS \
  "https://api.anthropic.com/v1/compliance/transparency_log/checkpoint?organization_id=25f6429a-3293-49bf-afed-cb312911554b" \
  -H "x-api-key: $ANTHROPIC_COMPLIANCE_ACCESS_KEY" \
  -H "anthropic-version: 2026-10-21"
```

The UUID above is illustrative. The tagged `org_...` ID is accepted too.